An agent that serves users in California and should skip a particular site needs two web search settings on Claude Managed Agents: `user_location` for localization and `blocked_domains` for the exclusion. An agent confined to trusted sites would use `allowed_domains` in place of `blocked_domains`. In both cases the fields are set on the `web_search` entry of the agent toolset.